"File not found" greets a developer who tries to run `build-report.mjs` after grading a Claude-powered pet-care question answerer. He assumes the Claude API skill was installed badly and considers reinstalling it.

Nothing is broken. The skill has two eval report builders in `shared/evals/report/`, and only one of them is guaranteed to be present. `build-report-lite.mjs` is always extracted with the skill. The full viewer, `build-report.mjs`, is not extracted, and neither is its `lib/` directory, so it is usually absent. Most projects therefore end up on the lite builder, which produces a single static `report.html`.

He should check for the full builder only in the extracted skill directory, next to the lite script, and not go looking for a copy elsewhere. When it is missing there, he runs `build-report-lite.mjs` with `node` or `bun` against his flow directory, `.claude/hillclimb/<flow>/`.